**Q: Abency plugin for Claude: aimed at agencies and community managers, correct?**

Correct. Abency's listing in the Claude marketplace names both groups as its audience: "Pensado para agencias y community managers que quieren operar más rápido desde Claude." In English, it is designed for agencies and community managers who want to operate faster from Claude. The rest of the description fits that audience, since Abency connects Claude to a marketing agency and lets one connection handle all of the agency's brands in natural language, covering social posts, keyword research, Google Search Console queries and ad analysis.